A closed work order showing no MES (manufacturing execution system) output was plainly run if an NCR (nonconformance report), inspection rows or a lot cite it. Such a record must not land under "Checked, nothing wrong"; consumers route it as an exception worded like "one-sided, contradicted by NCR-2026-0141". Downtime or maintenance on a machine with no production would not count, since only evidence of the missing activity itself qualifies. Claude for Manufacturing's `data-consolidate` skill leaves the record in Class 6 (genuine one-sided record) and names the contradicting file and record in `contradicted_by`.